`Failed to connect` and `Connection error` are two statuses that Claude Code shows for a Model Context Protocol (MCP) server, a local process or hosted service that gives Claude Code extra tools. The two statuses share a meaning: either the server didn't start, or its URL didn't respond. Either one can also appear when an HTTP server rejects the token set in `headers.Authorization`. A missing token is reported differently. If the server wants a token and none has been configured, Claude Code shows `! Needs authentication`. Statuses are visible in `/mcp` inside a session and in `claude mcp list` from the shell.